**Q: My chat app on Claude Fable 5.2 sometimes needs deeper reasoning halfway through a long conversation. Can I adjust that without losing my prompt cache hits?**

Yes, with per-message effort. The effort parameter controls how deeply Claude Fable 5.2 thinks. To change it partway through a conversation and keep your prompt cache hits, send a per-message effort message with `role: "system"` in your Messages API conversation. Use that message in place of changing `output_config.effort` from one request to the next.

Two conditions apply: per-message effort is in beta, and you can use it only where your platform supports it. If you're migrating code from Claude Fable 5 that varies effort between requests, move that change into the system message on supported platforms.